The weekly usage limit on the Claude Max plan resets at a fixed time each week that is assigned to the account. The reset day and time stay the same regardless of when the user starts using Claude or when the subscription began. Each cycle provides the full weekly allowance. The next reset time appears in Settings > Usage.